**`external_storage.delete` (Python)**

`client.beta.organization.external_storage.delete` removes an External Storage through the Admin API. An External Storage is the record Anthropic keeps of a customer-owned Amazon S3 bucket for Enterprise Frontier Safeguards (EFS, in beta), and it is distinct from the bucket. The call takes the record's ID. While the organization's policy lists the bucket, Anthropic refuses the call, so remove the bucket from the policy beforehand.

```python
import anthropic

client = anthropic.Anthropic()

deleted = client.beta.organization.external_storage.delete(
    "estrg_01SDCCSbTxrXDpWc1phhtcfK"
)

print(f"id: {deleted.id}")
```